Access can silently widen when self-hosted Claude Managed Agents moves to 0.20.0 and a custom authorization service (a policy engine replacing the built-in roles) still has rules written for old action names. Some actions were renamed and others split, so a deny on the earlier name leaves the new name uncovered. Update the service ahead of the servers by putting the new names into its rules and grants, while retaining the earlier ones that a rollback would depend on. To find the names, search the documentation in the new archive for `authorizer@v1`.